Builders using a deck-and-fence quoting app keep tapping "retry" because the screen stays blank while Claude reasons about materials. The developer's stopgap is a countdown timer that has no connection to the work being done.

Thinking titles replace that timer with short status lines that stream while Claude thinks. Two conditions come first. The feature is in beta, so every request must carry the beta header `thinking-display-titles-2026-12-01`, and without it `"titles"` returns a 400 error. It is also limited to select models, and `claude-sonnet-5-6` is one of them. The Python SDK call on the Messages API passes the header through `betas`:

```python
client = anthropic.Anthropic()

with client.beta.messages.stream(
    model="claude-sonnet-5-6",
    max_tokens=16000,
    betas=["thinking-display-titles-2026-12-01"],
    thinking={"type": "adaptive", "display": "titles"},
    messages=[{"role": "user", "content": "List materials for a cedar deck with stairs."}],
) as stream:
    for event in stream:
        if event.type == "thinking" and event.thinking:
            print(event.thinking, end="", flush=True)
```

A thinking block can have several titles or none, so the app shows its own indicator until one arrives.